**One laptop ignores everything we set in the Enterprise Admin Console, hooks included. It has its own Claude Code managed settings. Related?**

Very likely. Look at whether those managed settings name your organization. On a computer whose Claude Code managed settings don't name it, Claude Code ignores your Enterprise Admin Console entirely, both in the terminal and in VS Code. Since nothing from the console is applied on that computer, the hooks you defined there don't run either.

So a computer having managed settings is not enough on its own for your console hooks to reach it. When hooks are missing on a particular machine, its local managed settings are one of the first things to inspect.